**Claude Code quits right after the setup script runs**

Lucía wrote a script that prepares an SVN checkout whenever she starts `claude --worktree`. After she added a friendly "All done!" message in place of the script's final line, Claude Code began printing an error that names a path and then quitting.

This is how Claude Code responds when it can't enter the worktree directory, the session's isolated working copy, at startup: it prints an error naming the path and exits with code 1. One possible cause is a `WorktreeCreate` hook, the hook that replaces default worktree creation, printing something other than the directory it created. Another is that the directory was deleted after it was set up.

Lucía restores the line that prints the directory and sends other output to stderr:

```bash
svn checkout https://svn.example.com/repo/trunk "$DIR" >&2 && echo "$DIR"
```

Had the hook been correct, she would check whether the named directory still existed.